To clear Claude for M365 sign-ins and connector tokens from a Mac, a user has to act in every Office app, since macOS gives each one separate storage. Windows can split storage between two Office apps too, and an app with its own storage retains those credentials until handled there. Within the storage in use, the step removes the browser copy of the sign-in, the copy in Office's storage, and the connector tokens, and it ends the session in other Claude task panes sharing that storage. It leaves the tokens of Microsoft's sign-in library in place. That step is signing out.